**Saw the "allow" event. Safe to run the tool?**

*Python, Claude Managed Agents. A `user.tool_confirmation` came through with `result` "allow", but `processed_at` is empty.*

Not yet. A confirmation without `processed_at` is only queued, and the server can still drop it, so ignore it. Anthropic's Python reference loop returns early in that case and records processed confirmations with `setdefault`, which makes the first processed one for a call the decision:

```python
if event.type == "user.tool_confirmation":
    if not event.processed_at:
        return
    states.setdefault(event.tool_use_id, event.result)
```

It accepts that decision whoever sent it, including another client or an earlier run of your process. A script with access to an API key can therefore approve its own call. If you can't keep credentials away from it, record your user's answer before sending it and run an `ask` call only if that record allows it.